**Avoiding a restart between design and code**

A finished design does not have to be rebuilt from a screenshot when it is time to turn it into software. Claude Design can hand it off to Claude Code, which picks up from the work already done. Existing work is reused at the beginning too: a user can pull in a design system so that new designs begin from components that already exist. The command for pulling it in is the following.

```
/design-sync
```